Some gateways require a short-lived token on the model requests that pass through them. Claude Code addressed that case in version 2.1.341 by letting a command supply extra HTTP headers for its model requests. The command is configured through a setting that the release introduced under the name `customHeadersHelper`.